**`claude mcp add` and the skill limits it doesn't test**

`claude mcp add` adds an MCP server directly to Claude Code. For a server added directly in this way, Claude Code skips two sets of limits on skills served over MCP. One is the 32 KiB limit on `SKILL.md` frontmatter as JSON. The other is the set of limits on scanned skills, which cover fetch time, file types and paths for skills that Anthropic scans. The developer must check both sets by their own means.

```bash
claude mcp add --transport http docs https://mcp.example.com/mcp
```